Dev is a freelance illustrator whose phone keeps buzzing with updates about mailing lists and promotions. He has started ignoring the messages, and last week he nearly overlooked a moved deadline.

The updates come from Claude Duet (research preview), the proactive agent that monitors his connected apps and messages him in one ongoing thread. He can tune them by telling Claude Duet what he wants to hear about and how often. To cut the noise, he can write:

"Leave newsletters out of my updates. I only want to hear about email that needs a reply from me."

To get more of what helps, he can answer a useful alert with:

"Good catch. Whenever a date changes, tell me, and also tell me what else it affects."

Claude Duet can save notes about his preferences, so it becomes more tuned to him over time.